**Q: I'd love for people to click an option instead of typing a reply to my Zoom bot. How does the Zoom plugin's example put buttons in a message, and what happens if I skip the styling?**

Buttons go in a body element with `type: 'actions'`. In the chatbot example of the partner-built Zoom plugin for Claude (anthropics/knowledge-work-plugins), each entry in that element's `items` has `text`, `value` and `style`. The `sendMessageWithButtons(toJid, accountId, options)` helper takes `title`, `message` and `buttons` from `options`, and any button without a style gets `'Default'`. It sends a title in `head`, then a text element, then the actions element:

```javascript
{
  type: 'actions',
  items: buttons.map(btn => ({
    text: btn.text,
    value: btn.value,
    style: btn.style || 'Default'
  }))
}
```